# Design note: a per-thread dashboard for Managed Agents on Amazon Bedrock

**Goal.** Show time, tokens and cost for the threads of Managed Agents sessions (beta, Claude API) on Amazon Bedrock.

**One row per thread.** A thread is an execution thread within a session. Each session has one primary thread plus zero or more child threads, so the table stores a row per thread and groups rows by session. Each row is filled from a call to Get Session Thread (Amazon Bedrock).

**Columns from the top level.** Anthropic's example response carries `id`, `session_id`, `parent_thread_id`, `status`, `type`, `created_at`, `updated_at` and `archived_at`, along with the nested `agent`, `stats` and `usage` objects. It shows `status` as `"idle"`, `type` as `"session_thread"`, and both `archived_at` and `parent_thread_id` as `null`, so those two columns accept nulls.

**Timing columns.** `stats` reports `active_seconds`, `duration_seconds` and `startup_seconds`. The name `active_seconds` also appears inside `usage`, so the columns keep the full path.

**Consumption columns.** The example `usage` object looks like this:

```json
{
  "active_seconds": 0,
  "cache_creation": {
    "ephemeral_1h_input_tokens": 0,
    "ephemeral_5m_input_tokens": 0
  },
  "cache_read_input_tokens": 0,
  "input_tokens": 0,
  "list_cost": {
    "amount": "2500",
    "currency": "USD"
  },
  "output_tokens": 0,
  "server_tool_use": {
    "web_fetch_requests": 0,
    "web_search_requests": 3
  }
}
```

Token and request counts are JSON numbers, but `list_cost.amount` is a string. The loader parses it separately and stores `currency` next to it.